**Reviewing a pull request for our Claude Enterprise MCP tunnel chart. How can I tell from `values.yaml` who is creating the certificates?**

Read the `certificates` block. The key under it picks the option for the Helm install, and its value names a Kubernetes Secret:

| Option | Key and value |
| --- | --- |
| Setup token | `setupTokenSecret: tunnel-setup` |
| Your own CA | `caSecret: tunnel-ca` |
| Your own server certificate | `serverCertSecret: tunnel-tls` |

The starter `values.yaml` for the tunnel uses the setup token form. Choosing your own certificate authority (CA) or your own server certificate means swapping out that entire block, so the pull request should show the old block replaced rather than extended. For your own CA, the result is:

```yaml
certificates:
  caSecret: tunnel-ca
```